What should Claude Sonnet 5.5 say when an environment offers no way to run tests, a type-checker, a build, or the command it changed? It should report the gap and hold back from claiming success, and a syntax-only pass or a command that never started is no substitute. This fallback is reserved for cases where every real check is impossible. It comes from the closing sentence of the verification paragraph recommended for the model's coding system prompts:

```text
Only if no real check can run here, say which one you did not run and why instead of reporting the change as done.
```